**Q: I keep seeing the name "Clio" come up around Anthropic, and I honestly thought it was just another name for the chatbot. What does it do?**

Clio has a different job: it analyzes usage patterns while protecting user data. Anthropic explains how the analysis and the protection work together in an Anthropic Privacy Center article called "How does Clio analyze usage patterns while protecting user data?" That article sits in the Commercial Customers collection at privacy.claude.com, the collection that covers the API, the Console, and the Team and Enterprise plans. Start there if you want to understand how Clio treats user data during its analysis.